Patent claims are written at the level of what a thing does and how it does it, so a label such as "a database" or "an AI agent" gives a freedom-to-operate triage little to work with. When a description is that thin, Claude is instructed to ask one follow-up covering three points: the product's function, its mechanism, and the piece the user thinks might be novel. The instruction to push once for this technical essence comes from the `fto-triage` skill in Anthropic's claude-for-legal ip-legal plugin.